**Q: A colleague told me that just reading the infringement triage memo from the ip-legal plugin could count against us later on damages. Is that a real concern or is she being overcautious?**

She is repeating a warning that the skill itself gives. Under damages posture for utility patents, the `infringement-triage` skill in Anthropic's claude-for-legal repository lists willfulness and says that "reading this triage may factor into willfulness," pointing to the willfulness note in the FTO (freedom-to-operate) skill, `fto-triage`. The wording is "may," so it is a caution and not a prediction. The rest of the damages posture covers lost profits versus reasonable royalty (the Georgia-Pacific factors), marking, and pre-suit notice. The output is routed to patent counsel.